Undercounted spend is the risk when a Claude API cost tracker reads only the top-level totals in `usage` while the beta advisor tool or compaction is turned on. Part of the token usage never reaches those totals. The complete record is `usage.iterations`, so the tracker should add up its entries in place of the totals. If Claude Opus 5.5 runs the task with a Claude Fable 5.1 advisor, for example, the `advisor_message` entries are priced at Fable 5.1's rates.